Switching off up-front thinking needed a code edit for anyone upgrading from Claude Sonnet 5 to Claude Sonnet 5.5, which launched on September 28, 2026. The old thinking type, `"disabled"`, had to be swapped out, and the request's effort had to be `high` or lower for the new setting to apply. The replacement value was `between_tools`, sent as `thinking: {"type": "between_tools"}`.